The `period-type` argument of the `/financial-statements` command in Anthropic's finance plugin accepts four values, each tied to its own comparison. With `monthly`, a single-month P&L (profit and loss statement) is compared with the prior month and the prior-year month. With `quarterly`, a quarter's P&L is compared with the prior quarter and the prior-year quarter. The value `annual` gives a full-year P&L against the prior year, and `ytd` gives a year-to-date P&L against the prior year's year-to-date figures.

```
/financial-statements <period-type> <period>
```